**Q: I've built several phone integrations. Which design ideas from Zoom's CRM-Sample repository does the Zoom plugin for Claude consider worth keeping?**

Four architecture patterns are adopted in the phone skill's reference file, `crm-sample-validation.md`, part of the partner-built Zoom plugin in anthropics/knowledge-work-plugins:

- Smart Embed, the Zoom component that the app's UI renders in an iframe, is placed in a dedicated iframe sidebar component.
- OAuth tokens are handled only on the server, using `next-auth` callbacks.
- API routes read the session token and call the Zoom Phone APIs.
- A client-side event listener receives Smart Embed message events.

Token handling and the API routes sit on the server side of the app, while the iframe and the event listener sit on the client side.